# Decision Guide: Choosing a Connection Path for the Claude Office Add-in

An admin using `/claude-for-msft-365-install:setup`, the wizard in Anthropic's `claude-for-msft-365-install` plugin, must decide how the Claude Office add-in will reach Claude without calling Anthropic's API. The questions below follow the wizard's logic.

**Is an LLM gateway such as LiteLLM, Portkey or Kong already running?**
The wizard asks this first because, in its words, it is "the thing admins get wrong." A yes means the `gateway` path. What sits behind the gateway does not change the answer: a gateway that routes to Vertex or Bedrock is still the system the add-in talks to, rather than Google or AWS. Nothing needs provisioning. The manifest takes `gateway_url`, and `gateway_api_format` is added when the gateway does not use `/v1/messages`.

**No gateway: where does the infrastructure live?**
The wizard points to `vertex` or `bedrock` on that basis, and the add-in authenticates directly to the chosen cloud provider.

**Choosing Vertex: is Entra admin consent required?**
The Vertex path signs in with Google OAuth, not Entra. Admin consent is unnecessary unless the organization also opts into per-user config.

**Using Azure AI Foundry: with a key or without one?**
- *With a key:* the `foundry` path needs a Foundry resource and an API key, recorded as `azure_resource_name` and `azure_api_key`.
- *Without a key:* keyless `foundry` relies on per-user Entra sign-in. It needs a Foundry resource and the organization's own Entra app, and the manifest carries `azure_resource_name`, `entra_sso=1`, `graph_client_id`, `entra_scope=https://cognitiveservices.azure.com/.default` and `gateway_auth_source=entra`.